**Trying to migrate an MCP tunnel, but its settings page is nearly bare: no banner, nowhere to manage connect tokens. Is something broken?**

That page is telling you the tunnel's starting point. In Claude Enterprise, a tunnel whose page under Organization settings > Tunnels lacks both a **Connect tokens** section and a banner is a research preview tunnel, and your organization doesn't yet have access to MCP tunnels. Access granted for the research preview doesn't carry over.

Your next move is to contact your Anthropic account team and request access to MCP tunnels. After that, open the tunnel's page again and pick the migration path from what it shows then. The research preview tunnel in claude.ai keeps working.